**HR, legal and marketing tasks compared by what Claude checks against**

Many sample tasks on Anthropic's Claude product overview page measure the work against a reference. The demos are illustrative and are labelled "Opus High."

| Area | Reference or input | What Claude produces |
|---|---|---|
| HR | Leveling guide v4 | An edited job description with seven marked changes, plus an interview kit |
| HR | The People readout skill | A five-slide executive readout of an engagement survey, shaped like the last wave |
| HR | The budget and a letter template | A merit analysis, then 738 compensation letters |
| Legal | CourtListener | Three verified citations and a case-law memo, precedent first |
| Legal | Everlaw documents tagged to a witness | A chronology and a spreadsheet of 19 deposition questions |
| Legal | The company playbook | A redlined MSA |
| Marketing | Brand guidelines in Google Drive | A proof sheet of three 4:5 social posts |

Several of these demos leave items flagged. In the merit analysis, Claude runs 751 eligible staff against the 3.0% pool, flags seven rows and holds four decisions. In the MSA review, it redlines four clauses and flags two that the playbook doesn't cover.

The feedback tasks work from messages. One demo reads 214 survey replies in Gmail and 183 mentions in the Slack channel #brand-mentions, sorts them into themes with counts, and writes a readout in Microsoft Word with priorities first. Another reads customer feedback from Slack and Gmail, matches each theme to a roadmap item, and writes a digest in Word.